# Questions and Answers for Organization Owners Adding the Candid Connector to Claude

*The Candid connector gives Claude access to Candid's nonprofit and philanthropic data. It is in beta, with core functionality available.*

**How does an owner add it on a Team or Enterprise plan?**

Open Admin settings > Connectors and select Browse connectors. Search for Candid, select it, and then select Add to your team.

**Will it raise our costs?**

Basic search carries no extra charge on any paid Claude plan, and the connector is open to all paid plan users.

**Does everyone need a Candid login?**

A separate Candid account is not required for basic search. Certain advanced features may call for additional authentication.

**What data does the connector read, and what does Candid receive?**

It reads only nonprofit information that is publicly available. Personal user data is not shared with Candid. Search queries serve one purpose, which is retrieving relevant results.

**What does a typical request look like?**

A colleague doing grant research might write, "Find foundations in California that fund youth education programs." Claude applies filters for location and subject, and it replies with the foundations that match. The reply includes Candid profile links, mission focus and transparency seal details. The seals of transparency are Candid's four levels (Platinum, Gold, Silver and Bronze), running from the most comprehensive information down to basic core organization information.

**Who answers questions about Candid itself?**

Send Candid-specific questions to partnerships@candid.org.